An engagement census is a count of how many runs actually follow each instruction in a prompt. Within a cost-reduction search for a Claude app, it sorts the prompt into dead text, which the model ignores, and obeyed scaffolding, which it acts on. The census does not price anything. An instruction can be widely followed and still contribute little to the bill: in one measured case, a plan-file instruction obeyed in 17 of 20 runs was deleted with no saving. Establishing cost takes a cost measurement.